# Briefing: Web Search Defaults for Claude Enterprise

**Announced:** December 16, 2026, in the Claude changelog
**Effective date for existing organizations:** January 15, 2027
**Filed under:** IT and admins, Enterprise accounts

## What the feature does

Web search is the capability that lets Claude search the web and read linked pages. The search results count toward usage.

## What Anthropic announced

The entry, titled "Web search turns on by default," covered three groups within Claude Enterprise.

1. **New organizations.** According to the December 16, 2026 entry, web search is on by default for new Enterprise organizations.
2. **Existing organizations with no saved setting.** Anthropic said that web search would turn on for them on January 15, 2027. The condition is specific: the change was described for existing Enterprise organizations that haven't saved a setting for web search.
3. **Custom roles.** Also on January 15, 2027, web search would be added to the custom roles that can use chat.

## Who is left out

Anthropic stated that organizations with HIPAA or CMEK aren't affected, and neither are those on K-12 programs. That exception applies to the default for new organizations, to the January 15 switch for existing organizations, and to the addition of web search to custom roles.

## Two dates to keep apart

December 16, 2026 is the day the entry was published, and it described the default for new organizations in the present tense. January 15, 2027 is the day it gave for the changes to existing organizations and to chat-capable custom roles.